A department chair reading through an AI lesson-planning tool's instructions is puzzled. She finds the step where the lesson is constructed, and it is only a few lines long. Where, she asks, are the rules for how a science lesson differs from a phonics lesson?

In Anthropic's `k12-lesson-plan-creation` skill, Step 3 (Build the lesson) delegates that detail. Each subject has its own pedagogy, kept in a subject reference file such as `references/science.md` or `references/ela.md`. Step 3 tells Claude to follow the build section of whichever file matches the request. That section covers four things: curriculum branching, grade-band structure, section structure and non-negotiables.

Step 3 adds one rule of its own on top. Claude must respect the skill's copyright guardrail while building, which means never reproducing a curriculum's student-facing text verbatim.